**Targeting users by group or email domain on a Claude apps gateway**

A policy meant for members of group `a` who also have an `example.com` address combines two conditions, and both have to hold:

```yaml
match: { groups: [a], email_domain: example.com }
```

Membership in any one listed group satisfies `groups`, which reads the JWT's `groups` claim and demands the identity provider's exact casing. `email_domain` ignores case, accepts a single domain per policy, and looks at the text following the last `@` of the `email` claim. With no conditions, as `match: {}`, a policy reaches all authenticated users. These are the forms of the `match` block in Claude apps gateway managed policies.